Claude Opus 5, Claude Sonnet 5.5 and Claude Haiku 5.5 support per-message effort in beta on the Claude API, where a `system` message with `output_config.effort` can change the effort level during a conversation. None of the three is listed for this feature on Amazon Bedrock or on Amazon Bedrock (`bedrock-runtime`). On Amazon Bedrock, attempting it with Claude Opus 5 returns a 400 error reading `Extra inputs are not permitted`.